A logistics firm has a route-planning assistant pinned to `claude-fable-5-1`. A developer is about to start a second tool for warehouse scheduling and wonders two things: whether the existing assistant's model is still offered, and whether to copy its configuration.

Claude Fable 5.1 (`claude-fable-5-1`) and Claude Mythos 5.1 (`claude-mythos-5-1`) are the previous versions of their lines, and the Claude API still serves both. The route planner can therefore keep its current ID. The scheduling tool is new work, and for new work the 5.2 versions are preferred: `claude-fable-5-2` in place of Fable 5.1, and `claude-mythos-5-2` in place of Mythos 5.1. Claude Mythos 5.2 is limited to verified organizations, and others use `claude-fable-5-2`. For this firm's new tool, the developer changes the copied model setting to `claude-fable-5-2`.